**So I've got a byte array coming from C#, and my native library wants a raw pointer and a length. What stops .NET from moving the array while the native call is using it?**

Pinning does. The C++/CLI buffer pattern in the Zoom plugin's UI Integration Guide for Zoom Video SDK Windows returns early if the `array<Byte>^` is null or empty. It then pins the array with a `pin_ptr`, which prevents the garbage collector from moving it, and passes the pointer along with `data->Length` to the native object `m_pNative`. The `pin_ptr` unpins the array automatically when it goes out of scope.

```cpp
void SendData(array<Byte>^ data) {
    if (data == nullptr || data->Length == 0) return;

    pin_ptr<Byte> pinned = &data[0];
    unsigned char* nativePtr = pinned;

    m_pNative->sendData(nativePtr, data->Length);
}
```